Earlier versions of Claude Desktop in third-party (3P) deployments created an API key in the organization during one kind of sign-in. From v3.1623.0, released on 2026-10-20, the app holds on to the sign-in itself and creates no key. If an older version already made a key, that key stays in use up to the user's next sign-in. The option affected is "Sign in with Claude Console".